An engineering director finds that a record in one of the company's systems was changed overnight. His team lets an AI assistant act from Slack, and he wants to be able to tell what it did and which person requested it.

Claude Tag, Anthropic's product for bringing Claude into Slack as @Claude, is designed with this question in mind. Claude has its own account in the organization's systems, not a borrowed login. Every credential's use is logged.

Anthropic says the result is that "what did Claude do, and who asked for it?" always has an answer. Because Claude acts under its own identity and each use of a credential leaves a log entry, the director can establish what Claude did and who made the request.